**Materials for the cold-start interview**

The cold-start interview (`/law-student:cold-start-interview`), the first-run setup of the Law Student Plugin in Anthropic's claude-for-legal repository, asks students to bring their study materials. The README lists past outlines, graded essays, old exams (especially from the same professor), MBE (Multistate Bar Examination) question sets, syllabi and papers. Ten to twenty items is the target. With fewer than that, the practice profile is flagged `LIMITED DATA`, and downstream skills will be thinner until the student adds more.